A Claude user who wants data from The Economist's Trump tracker retrieved and shown in visual form can look in the Claude marketplace on claude.com for a plugin with the tagline "Polls, charts & insights". Its listing describes two jobs, fetching the tracker's data and visualising it. The plugin is named The Economist - Graphs.